A startup's two-person modelling group has already finished designing and selecting its binders when a colleague points them to a set of validation checks that was meant to guide each selection round. They wonder whether it is too late to use it.

The binder-gauntlet skill, from the anthropics/life-sciences repository, covers this case. If it is discovered only at the end of a campaign, it says to run the checks in the listed order on the final set of designs. That order starts with controls, continues through the shortlist and re-prediction checks, the consensus rule and the checks on leads, and ends with the remaining items and the write-up. One disclosure is required: the dossier, the markdown report of the results, must say that the skill was applied post hoc, meaning after the design work rather than during it.